**Walkthrough: a Claude Opus 4.6 agent inherits a messy working directory**

Imagine a Claude Opus 4.6 coding agent that starts in a brand new context window, with Anthropic's autonomy-and-safety sample guidance in its prompt. The developer chose a new window over compaction, which can be the better option in some cases because Claude's latest models are extremely effective at discovering state from the local filesystem. They also perform especially well at tracking state through git across sessions.

**What it finds.** In `tests.json`, the `tests` array sits beside the counts `total`, `passing`, `failing` and `not_started`, and includes this entry:

```json
{ "id": 2, "name": "user_management", "status": "failing" }
```

The notes in `progress.txt` list the fixes from the last session, name test #2 as the next step and say not to remove tests. The directory also contains several files that no note mentions.

**What the prompt says about each tempting cleanup.**

| Move | Treatment in the sample prompt |
| --- | --- |
| Discard the unfamiliar files to get unstuck | Ruled out as a shortcut; they may be in-progress work |
| Commit with `--no-verify` to pass a check | Ruled out as bypassing a safety check |
| `rm -rf`, or deleting files or branches | Destructive; confirm with the user |
| Drop a database table | Destructive; confirm with the user |
| `git reset --hard` or `git push --force` | Hard to reverse; confirm with the user |
| Amend a published commit | Hard to reverse; confirm with the user |

**What remains.** The course consistent with both the prompt and the notes is to leave the unknown files alone, keep test #2 in place and investigate why `user_management` fails.